A student building an API on a Windows laptop works in WSL2. Her server is running and answers her own requests, but the test script that Claude Code runs for her finds nothing listening on localhost.

The script is looking at a different localhost. With Claude Code's Bash sandboxing on, Claude's shell commands run in a sandbox, and on Linux and WSL2 each sandboxed command gets a localhost separate from the computer's. Her server isn't on it.

To let the script reach the real server, she adds a pattern for that command to the `sandbox.excludedCommands` list. A command matching the pattern can run unsandboxed, with the same access to files and hosts that she has, so the pattern should match only the command she needs. The `sandbox.network.allowLocalBinding` setting that a classmate recommended is the fix for macOS.